A freelance translator has Claude Desktop on her MacBook and uses it all day. A colleague mentioned that the Mac app has a feature she might have missed, something with "quick" in its name, but could not remember what it was called.

The feature is quick entry, which is part of Claude Desktop on Mac. The Claude Help Center has an article devoted to it, "Use quick entry with Claude Desktop on Mac", and the title ties the instructions to the Mac. To find it, the translator opens the Claude Desktop collection and looks under the General heading, where the quick entry article is listed together with "Install Claude Desktop" and the deployment guides for Windows and macOS.